An engineering firm's administrator once flipped a switch that paused the automatic cleanup of old sessions, because project teams like to revisit conversations from earlier builds. She wants those conversations to survive.

The switch is `sessionRetentionHold` (Suspend session deletion), a third-party (3P) setting that Claude Desktop v4.16336.0 (2026-11-03) deprecated. It was set to be ignored from 12:00 PM PT on December 17, 2026, when retention periods permanently delete the idle sessions that it kept.

Keeping them takes these steps, in order:

1. Set all three retention periods to 3650 days where they are set.
2. Do the same in each per-group policy that sets one of them.
3. Once devices have the new periods, remove the `sessionRetentionHold` key.